A spreadsheet for a snow-removal contractor's assistant assumes the call that delivers the forecast to Claude is cheap, since it adds just one short sentence. In a Claude Messages API tool loop, billed input grows from one request to the next. The second request is billed for the tool definition, the question, Claude's call and the result, because it resends what came before and adds to it.

The `usage` field of each response shows the counts. With `claude-opus-5-6` and a single `get_weather` call, the first response reported:

```json
"usage": { "input_tokens": 610, "output_tokens": 74 }
```

The second reported:

```json
"usage": { "input_tokens": 720, "output_tokens": 41 }
```

Input rose from 610 to 720 tokens, while output went from 74 to 41. The spreadsheet needs a row for each request, filled from that response's `usage`, with both rows counted toward one answer.